A tutoring app keeps each student's session in a message thread on the Claude API and uses structured outputs, meaning JSON schema output and strict tool calls, to record quiz scores. After a reply stops with `schema_enforcement_failed`, the developer deletes it from the local copy and plans to carry on in the same thread.

That stop reason, which models later than Claude 5.5 can return when output doesn't match its schema, calls for leaving the response out of the history. With message threads a local deletion may not be enough, because the failed response can remain in the thread. The remedy is to start a new thread that omits it.

Streaming on threads has its own difference. If part of a strict tool call has already been streamed, the stream finishes with an `error` event, so the app must handle that event too.